**Consecutive `user` messages and async results**

Consecutive `user` messages are merged by the Claude Messages API. That matters for async tools, which let one tool call receive a running result and then further results. Any two results for the same call must have a response from Claude between them, and a second `user` message added directly after the first doesn't provide that separation. So when output becomes ready during a request that is still in flight, hold it. Send it in the message that follows the response to that request.